**New here. How do I ask for bigger tool calls and results when fetching a Claude cloud session's messages, and are there values to avoid?**

Two query parameters on the Compliance API's remote session messages endpoint (Claude Enterprise only) set the byte caps: `tool_use_input_max_bytes` and `tool_result_max_bytes`. Each defaults to 10,000 bytes. Pass a larger number, or `-1` for the server maximum of about 1 MiB per string. Avoid `0`, which returns 400 Bad Request.

```bash
curl --fail-with-body -sS -G \
  "https://api.anthropic.com/v1/compliance/apps/sessions/remote/cse_01WpQrStUvXyZaBcDeFgHjK6/messages" \
  -H "x-api-key: $ANTHROPIC_COMPLIANCE_ACCESS_KEY" \
  -H "anthropic-version: 2026-10-21" \
  --data-urlencode "tool_use_input_max_bytes=-1" \
  --data-urlencode "tool_result_max_bytes=-1"
```

Check `truncated` before parsing. A `tool_use` input that was cut off isn't valid JSON, so parse only untruncated inputs, or raise the cap and fetch again.